`trajectory/scores.tsv` records how each case has scored across the rounds of hill-climbing a Claude-powered app on an eval. It helps in picking focus cases for the next proposed change, but for that purpose it must be filtered to train rows only. Test rows belong to the held-out split, and feeding their score movement back into a change proposal is a leak of the held-out signal.